The Legal Builder Hub cold-start interview (anthropics/claude-for-legal) writes a freshness policy into the user's practice profile that describes when the skill-installer warns. Two limits are compared: the skill's own `last_verified` + `freshness_window`, and the threshold the user set for that category of content. According to the policy, once either has passed, whichever is tighter, the skill-installer surfaces a warning before running the skill.